OAuth apps in Claude Platform OAuth (beta) serve features in which other people approve a product's request with their Claude account, such as Signing in with Claude and Linked billing. They aren't needed for a simpler case. A developer who calls Claude for their own product, using their own organization's credentials, can skip creating an OAuth app and use regular Claude API authentication.